A veterinary clinic director does her best thinking away from the desk and wants her evenings with family back. She is curious how people who make AI tools fit them around life outside the office.

Anthropic gave two examples from its own staff when it introduced Claude Duet, an app where Claude works as a proactive agent and keeps working after the user steps away. Boris Cherny, who leads the Claude Code team, talks through his mental to-do list with Claude Duet on walks instead of saving the work for his desk. Chelsea Larsson, who leads the model and product behavior design team, hands it her to-do list before leaving to be with her kids, and it saves the results for an evening report. Anthropic says staff have used it to accomplish more and to leave more room for thinking and being present.